**Where strict rules for Claude Code belong**

Strict rules for Claude should go in `CLAUDE.md`, according to Anthropic's Claude Code changelog. The advice accompanies a change to auto memory made in version 2.1.348. From that release on, the auto memory file is not given to Claude as a set of instructions it has to obey exactly. The file whose presentation changed is `MEMORY.md`.